**Where do I find the reason a removal failed?**

*When removing an org member fails, I only look at the HTTP status, and a 403 doesn't tell me much. Is there something more specific?*

Read `error.details.error_code` in the response body. The Claude API's beta Remove User endpoint (`DELETE /v1/organizations/users/{user_id}`) puts its own error codes in that field. There are four of them:

- `cannot_remove_last_member`, with HTTP 400
- `api_key_requester_unconfirmed`, with HTTP 403
- `sandbox_egress_restricted`, with HTTP 403
- `concurrent_membership_change`, with HTTP 409

Since two codes share status 403, that field is how you tell them apart. Those four aren't the whole picture: any method of the API, this one included, can also return the general HTTP errors, so keep a fallback branch in your error handling.